Once a set of async functions has been decorated with `@tool`, the Claude Agent SDK workshop repo (anthropics/agent-sdk-workshop, Python) groups them into a single server before they go into the `TOOL_CATALOG` dict of `02-breakouts/_shared/tool_library.py`. The grouping needs two keyword arguments: `name`, a string that names the server, and `tools`, the list of decorated functions. The function that takes them is `create_sdk_mcp_server`:

```python
my_server = create_sdk_mcp_server(name="...", tools=[...])
```